Space efficiency is the reason tables are preferred for financials when an investment banking company profile has only one slide; a chart may appear there as a substitute for the table but not in addition to it. Profiles that run to several slides need two or three real charts made in PptxGenJS, and static images or placeholder divs are ruled out. Both instructions are part of fsi-strip-profile, Anthropic's strip profile skill in the investment-banking plugin of the anthropics/financial-services repository.